**`rbac_group_not_found` error (Claude API, beta RBAC Groups)**

`rbac_group_not_found` is an error code of the Claude API's beta RBAC Groups endpoints for Claude Enterprise. It comes with HTTP status 404 and means that the RBAC Group is not one of the organization's groups. The error's `details` field is a `BetaRBACGroupNotFoundErrorDetails` object, which repeats the same code:

```
error_code: "rbac_group_not_found"
details: BetaRBACGroupNotFoundErrorDetails
  error_code: "rbac_group_not_found"
```